**Two governance questions in enterprise Claude deployments: a comparison from Quantium**

Justin Spratt of Quantium, an Australian company that builds AI and data solutions and deploys AI agents for large enterprises, discussed two different governance concerns in a Claude Enterprise customer Q&A with Anthropic. One arises when customers choose where their agents run. The other arises when they roll out Claude Cowork, Anthropic's tool that lets Claude work with local files and carry out tasks autonomously for knowledge workers.

| | Choosing an agent platform | Rolling out Claude Cowork |
|---|---|---|
| Situation | Sophisticated digital-native customers treat the agent layer as a choice separate from their cloud infrastructure | Cowork's capability has increased |
| Governance concern | Data governance, which Spratt called a gating issue for those customers | Balancing that capability with Quantium's trust obligations |
| What Spratt pointed to | Quantium's relationship with Snowflake and Databricks, whose governance layer and pipelines he described as strong | Identity management, one of the major components Quantium was thinking about |

In the first case, Spratt's reasoning starts from a technical fact as he sees it: data must reach a model to create value, yet the hyperscalers (the large cloud providers) genuinely interoperate. That interoperability is what lets advanced customers pick their agent layer on its own terms, and it is why he said data-platform partnerships matter.

The second case concerns identity rather than data platforms. Spratt said Quantium was carefully weighing how to handle Cowork's growing abilities in light of its trust obligations, and the identity question sat near the centre of that deliberation.